**Q: We have an old desktop program with no API whatsoever. Can Claude operate it somehow?**

The computer use tool on Claude Platform is meant for this case. It operates a full desktop: Claude receives screenshots and issues mouse and keyboard actions, so it can drive any application that a human can. That breadth means it subsumes most other tools. Choose it when a task requires arbitrary GUI interaction that more specific tools can't reach. Legacy software without an API, like yours, is one such situation. Visual verification steps and workflows that span multiple desktop apps are two others. It is also the slowest option, so keep narrower tools for any parts of the job that they can handle.